The Safety Cases API always gives a reason for a closed Safety Case, which the Safety Case file in your Case bucket doesn't always do. A Safety Case, part of Enterprise Frontier Safeguards (beta), is Anthropic's request that your team investigate a set of messages. If the closed file shows `status.reason` as `null`, you can read the same Safety Case through this API on Claude Platform to get the reason.